A new hire on a currency desk has the LSEG Financial Analytics Plugin, from Anthropic's anthropics/financial-services repository, and wants to look at euro-dollar option volatility. He is unsure what to type after the command name.

The plugin's `/analyze-option-vol` command declares this argument hint:

```
<underlying e.g. .SPX or EURUSD> [strike] [expiry]
```

The underlying comes first and is required. The strike and expiry, shown in square brackets, are optional. For his case the shortest form is:

```
/analyze-option-vol EURUSD
```

He also wonders where the interpretation comes from once the numbers are back. The command itself lays out the workflow of tool calls, and it points to a separate skill, **option-vol-analysis**, for domain knowledge on interpreting the vol surface (implied volatility across strikes and expiries) and on analyzing the Greeks, the option's price sensitivities.